**Our app is adding a model picker. Does that affect the Agent Skill we already shipped?**

*We built and checked the Skill on one Claude model. Soon users can choose among Claude Haiku, Claude Sonnet and Claude Opus.*

It does. An Agent Skill acts as an addition to a model, so its effectiveness depends on which model sits underneath. Test it with every model you plan to offer, and ask a different question for each:

- **Claude Haiku** (fast, economical): is there enough guidance in the Skill?
- **Claude Sonnet** (balanced): are the instructions clear and efficient?
- **Claude Opus** (powerful reasoning): has the Skill avoided over-explaining?

Since all three will be in your picker, all three belong in your testing, including the two you have not yet tried.